**Budgeting for Claude Opus 5.6 with Claude Opus 5.5 numbers**

*The legal summarization cost estimate I found covers Claude Opus 5.5, but I plan to use Claude Opus 5.6. I assume the newer model is pricier, so those figures are useless to me?*

The two models are priced identically, so the figures are still useful. Claude Opus 5.5 charges $4.00 USD per million input tokens and $20.00 USD per million output tokens, and Claude Opus 5.6 has those same rates. An estimate worked out for Claude Opus 5.5 therefore serves as a guide for Claude Opus 5.6.

Treat it as a guide and not an exact quote. Tokens are the units that input and output are billed in, and the token counts can differ between the two models. Equal rates applied to different counts produce different totals.